While reviewing a pull request, Declan notices that a junior colleague has pasted a freshly generated token into the project's `.env` file, beside the permanent credentials. The colleague asks why that would be a problem, since everything else lives there.

The token is `ZOOM_COBROWSE_SESSION_TOKEN`, used with the Zoom Cobrowse SDK. The Zoom plugin's Cobrowse SDK reference, in the `anthropics/knowledge-work-plugins` repository, does not count it among the standard `.env` keys, which are `ZOOM_SDK_KEY`, `ZOOM_SDK_SECRET` and `COBROWSE_BASE_URL`. It lists the token separately as a runtime-only value, meaning one that exists while the application runs. The guidance is conditional and direct: "If your implementation mints short-lived tokens, store them in memory/cache only." Their service does mint such tokens, so Declan asks for the line to be removed from the file and the token held in memory or a cache.